**Code review: `summarize_entity` from the Claude Cookbook knowledge graph guide (Python)**

This function gathers what a NetworkX graph knows about one entity and asks Claude for a profile.

```python
def summarize_entity(name: str) -> EntityProfile:
    docs_with_entity = G.nodes[name]["source_docs"]
    excerpts = "\n\n".join(
        f"[{d['title']}]\n{d['text']}" for d in documents if d["title"] in docs_with_entity
    )
    relations = (
        "\n".join(
            f"- {name} --{d['predicate']}--> {tgt}" for _, tgt, d in G.out_edges(name, data=True)
        )
        + "\n"
        + "\n".join(
            f"- {src} --{d['predicate']}--> {name}" for src, _, d in G.in_edges(name, data=True)
        )
    )
    response = client.messages.parse(
        model=SYNTHESIS_MODEL,
        max_tokens=4096,
        messages=[
            {
                "role": "user",
                "content": SUMMARIZE_PROMPT.format(
                    name=name, etype=G.nodes[name]["type"], excerpts=excerpts, relations=relations
                ),
            }
        ],
        output_format=EntityProfile,
    )
    return response.parsed_output
```

**Implicit inputs.** The only parameter is `name`, yet the body reads the module-level graph `G` and the `documents` list, both built earlier in the notebook. Code that reuses the function has to supply them.

**Excerpts.** Every document whose title appears in the node's `source_docs` contributes its text, headed by the title in square brackets. Pooling several documents can bring in claims that disagree. The `SUMMARIZE_PROMPT` template covers that case by telling Claude to resolve contradictions "by preferring the most specific claim".

**Relations.** The graph is directed, so the function walks both `G.out_edges` and `G.in_edges`. Outgoing edges put the entity on the left of the arrow and incoming edges put it on the right. Dropping either half would hide part of the neighborhood from Claude.

**The call.** `client.messages.parse` is the structured outputs method used here with the Anthropic Python SDK. `EntityProfile` is a Pydantic model passed as `output_format`, and `response.parsed_output` comes back as that type. `SYNTHESIS_MODEL` is set to `claude-sonnet-5-5`, with `max_tokens=4096`.